A platform engineer is moving a shipment-tracking agent from a laptop to a cloud container. Claude browses carrier websites there, and she wants to know which outbound traffic the container should permit so that a hostile page cannot reach internal services.

The agent uses the browser toolset, in beta in the Anthropic Python and TypeScript SDKs. What fits is an egress policy, a set of outbound rules enforced by the container's network, with three parts:

- Block link-local and private address ranges in both IPv4 and IPv6, including the cloud metadata address `169.254.169.254`.
- Allow outbound connections only to hosts the task needs, here the carrier sites. If the rules match IP addresses, resolve the allowed hostnames when the container starts.
- Allow DNS only to the container's resolver.

These rules matter because the toolset's URL policy does not see where a name resolves, and request interception misses some requests.